# Review of a draft cleanup checklist for Claude plugins

A teammate drafted three instructions for tidying up Claude plugins (packages of skills, MCP connectors, commands and agents) in claude.ai. Each needed a correction.

**Draft line 1: "To disconnect a plugin's connector, remove the plugin."**

That removes more than necessary. A connector bundled with a plugin gives Claude access to an external tool or data source, and it can be disconnected separately. Open the plugin's page, find the connector under **Connectors**, and disconnect it there. The plugin stays installed and its skills still load, though a skill that uses the connector's service can't reach it until the connector shows **Connected** again.

**Draft line 2: "To remove a plugin, switch off its toggle."**

The toggle only turns the plugin off. Taking it off your account is a menu action: open the plugin, open its menu, and select **Remove**. Add a note for Team and Enterprise plans that a plugin the organization has made required can't be removed.

**Draft line 3: "To drop a marketplace, remove its plugins one at a time."**

The marketplace, meaning the source those plugins were installed from, has its own removal path. Replace the line with these steps:

1. On the plugins page (claude.ai/customize/plugins), select **Add**, then **Manage marketplaces**.
2. Open the menu next to the marketplace and select **Remove**.
3. Confirm with **Remove** in the **Remove marketplace?** dialog.

Tell readers to check the dialog before confirming, because it lists any plugins that get uninstalled together with the marketplace. Mention too that a marketplace whose menu says **Managed by your administrator** can't be removed.